**Where `x-mcp-header` goes and which header it produces**

`x-mcp-header` is placed directly inside the JSON Schema of the `inputSchema` property that a Model Context Protocol (MCP) server wants mirrored. Under specification 2026-07-28, its value supplies the name portion of the resulting `Mcp-Param-{name}` HTTP header on the Streamable HTTP transport. With the schema below, calling the tool with `"region": "us-west1"` makes the client add `Mcp-Param-Region: us-west1` to the HTTP request.

```json
"inputSchema": {
  "type": "object",
  "properties": {
    "region": { "type": "string", "x-mcp-header": "Region" },
    "query": { "type": "string" }
  },
  "required": ["region", "query"]
}
```